How much can one overnight job spend? That question came up at a sports analytics company whose lead agent fans out across a full season of match reports. The developer wanted a limit of $25 on each job.

The lead is a Claude Managed Agents (beta) coordinator with dynamic workflows on, the feature that lets an agent start a run for work with many pieces. A session for such a coordinator should be given a budget, which is passed to `sessions.create()`. In Python:

```python
session = client.beta.sessions.create(
    agent=orchestrator.id, environment_id=env.id, async_tools={"type": "enabled"},
    budget={"type": "limit", "max_list_cost": {"amount": "2500", "currency": "USD"}},
)
```

The `amount` is a string in cents, so "2500" is $25 and "25" would be only 25 cents. On the `multiagent_20261001` type, workflows are on unless `workflows` is `{"type": "disabled"}`, so the advice also applies when `workflows` was left out.